**Q: I set `execution_identity` on my Claude Managed Agents agent in Amazon Bedrock. That locks every session to that role, and the sandbox runs under it too, right?**

Neither is the case. In the beta Create Agent endpoint for Amazon Bedrock (`POST /anthropic/v1/agents`), `execution_identity` names the IAM role in your account that a session of the agent can take when the create-session request names no role. It works as a fallback and places no limit on the roles of the agent's sessions: a create-session request can name another role.

It is also separate from the execution role of the session's sandbox. For example, when an agent mounts an S3 folder of skills, the sandbox's execution role has to be able to list and read that folder, and that role is not the one in `execution_identity`.